**Questions and answers on compacting while keeping thinking**

*Which feature summarizes old turns without breaking the reasoning in recent ones?*
On-demand compaction, a Claude API beta under `compact-2026-09-04`. It is the append-only route to background and keep-tail compaction, meaning a summary is produced while the conversation continues and recent turns are kept after it with their thinking still valid. The request field is `"compaction": {"type": "summarize"}`.

*Must the application pause until the summary is ready?*
No. Turns continue against the full history for as long as the compaction request runs. The rule in that window is to leave already-sent content unedited.

*Can any slice of the history be summarized?*
The request has to hold exactly the messages of an earlier request. Kept turns must follow the summarized ones directly, and the first kept message must not be mergeable into the last summarized message. The API would merge a same-role message or a `role: "system"` message.

*Does the summary draw on earlier thinking?*
The on-demand summarizer reads everything in the conversation, earlier thinking included, whether or not custom `instructions` are given. This separates it from threshold compaction, which leaves earlier thinking out when custom instructions are used on models with preserved thinking.

*What if no `compaction` block comes back?*
Read `stop_reason`. A value of `max_tokens` means the output was cut off, and `model_context_window_exceeded` means the summarization prompt did not fit. A value of `end_turn` means no text was written. The other two possibilities are `refusal` and `tool_use`. The application can try again with more room or fewer messages according to that reason, or simply carry on with no summary.